The zoom-oauth skill, a Zoom authentication reference in the partner-built Zoom plugin for Claude (anthropics/knowledge-work-plugins), labels the token lifecycle the most common issue in Zoom OAuth. It claims that 99% of OAuth issues stem from misunderstanding three things: token expiration, which is 1 hour for all flows; refresh token rotation, meaning the app must save the new refresh token; and revocation behavior, since revoking invalidates all tokens.